**Q: Claude for M365 sends little probe calls to our endpoint. Can I tie those to a device or user through the usual identifiers?**

No, those identifiers are absent. The short calls are test requests, which Claude for M365 sends to find out which models and features your endpoint supports, for example web search and code execution.

Ordinary requests for a model response include the add-in's name, a random device identifier, and a session ID, plus the user's account ID when the sign-in is a Claude account. The test requests carry none of these values, so you will not find an add-in name, device identifier, session ID, or account ID on them.